Mei leads platform engineering at a logistics company whose API account predates August 31, 2026. Her dispatch agent edits earlier turns on Claude Fable 5.1 without errors, so she assumes a move to Claude Fable 5.2 is only a change of model.

The account's age won't exempt it there. On Claude Fable 5.2 and Claude Mythos 5.2, preserved thinking applies to all API accounts, whenever they were created. The Messages API returns an error when the system prompt, tools, or messages before a prior thinking block (an encrypted record of Claude's reasoning) have been modified. The cutoff of August 31, 2026 (00:00 UTC) matters only for Claude Fable 5.1, Opus 5.5, Sonnet 5.5, and Haiku 5.5.

Before switching, Mei should find where the agent rewrites earlier turns and work through Anthropic's migration guide for the model, which has a full checklist.